**Why a correctly marked MCP App may have no tile**

An MCP App can satisfy every listing condition and still lack its own tile on Claude's Artifacts page. One cause is the number of marked tools: when a single connector marks many of them, tiles may not appear for all of its apps. Offering more than one app from a connector is supported, since Claude can list a separate app for every tool marked as a global entry point, but a tile for each one isn't guaranteed once there are many.